**Got a 429 with `retry-after` and also `x-should-retry: false` while deleting a project. Which one wins?**

`x-should-retry: false` wins, so don't send the request again. On the Compliance API's Delete project endpoint, for a claude.ai project in the new projects experience, this header is the first thing to check after a call that doesn't return 200. It outranks the 429 rule (wait `retry-after` seconds, then repeat) and the 5xx rule (repeat with backoff).

To see where things stand, call Get project details with a key that has the `read:compliance_user_data` scope and covers the project's organization. If the project comes back, it is not deleted yet. These endpoints serve Claude Enterprise organizations only.